**What Claude does when it adds a TypeScript file in the workshop**

A new `.ts` file written by Claude opens with two comment lines, one for copyright and one for the license:

```
// Copyright 2026 Anthropic PBC
// SPDX-License-Identifier: Apache-2.0
```

Whatever the file exports is exported by name, with no `export default`. The file also stays uncommitted, since a Git commit requires an explicit request from the user. All three conventions are set by the CLAUDE.md file of the Eval-Driven Agent Development workshop, in the GitHub repository anthropics/cwc-workshops.